**`memory_20250818`**

`memory_20250818` is the `type` string of the memory tool in the Claude API beta Messages endpoint (POST `/v1/messages`). The definition pairs it with `name: "memory"`, and these two fields are the required ones. The `name` value is how the model calls the tool, and it is also the name that shows up in `tool_use` blocks.

```json
{"type": "memory_20250818", "name": "memory"}
```